An explainability score is how a support team evaluates the explanations that accompany Claude's ticket routing decisions, looking at both their quality and their relevance. People do the scoring: human raters can grade each explanation on a scale, with 1–5 as one example. The goal is an average of 4 or higher.